The prospect-intake skill in Anthropic's Claude for Financial Advisors plugin sets two fallbacks for CRMs with limited tools. Where the tools can't attach a file, the summary Claude shows the advisor for approval proposes a note on the contact or opportunity instead. That note names the three intake files (Prospect Summary, Analyst Handoff and What-to-Expect Memo) and where they are saved, and it contains none of the Analyst Handoff's line items. Where the tools can't create a contact, the summary says so and the files are handed back.